**A first request to Claude on Foundry with an API key**

Jonas runs IT for a small publishing house. He holds a new API key and the name of a Foundry resource, and before handing them to the editors' tooling contractor he wants the shortest Python test that sends one message to Claude.

The Anthropic Python SDK, installed with `pip install anthropic`, covers this in two steps. First Jonas creates an `AnthropicFoundry` client, the class used for Foundry instead of `Anthropic`, with his key and resource name. Then he calls `client.messages.create`:

```python
from anthropic import AnthropicFoundry

client = AnthropicFoundry(
    api_key="...",
    resource="my-resource",
)

message = client.messages.create(
    model="claude-sonnet-5-6",
    max_tokens=1024,
    messages=[{"role": "user", "content": "Hello!"}],
)
```

The call names the model `claude-sonnet-5-6`, sets `max_tokens` to 1024, and supplies `messages` as a list holding one entry with the role `user`. The reply is stored in `message`.